**Is labeling and escaping enough to stop injection?**

No. Noting the origin of outside text, escaping its angle brackets and distrusting whatever any tool returns all make prompt injection less likely to succeed, but some risk stays after all three are in place. An agent that reads email or tickets through tools should apply them without counting on them to block a deploy, refund or payment. They are the mitigating practices for async tools, the Claude Messages API feature in which a call runs on while Claude works.